**Q: I marked a few connector tools as "Needs approval", so they'll always prompt me in Claude Cowork no matter which mode I'm in, right?**

Not in every mode. Cowork's approval mode controls when Claude asks before acting, and two of the modes, **Automatically approve** and **Skip all approvals**, also apply to your connectors. When Skip all approvals is selected, tools set to **Needs approval** run without asking you, so that setting won't produce a prompt.

Tool permissions are where you choose what Claude can use in each connector, and they're worth setting if you use either of those two modes. Just don't treat Needs approval as a safeguard under Skip all approvals, a mode in which Claude never pauses and which can put your data at risk.